The JSON verdict is what a per-case eval auditor (one model call per case in an eval of a Claude application) hands back:

```
{"case_id": "...", "flags": {"ambiguous": {"flagged": bool, "reason": "..."}, ...}, "overall": "ok" | "review" | "broken"}
```

`case_id` identifies the case. `flags` maps each issue type, such as `ambiguous`, to a boolean `flagged` and a `reason`. `overall` takes one of three values: `ok`, `review` or `broken`. After all cases have been audited, the verdicts are clustered by flag type, and the top issues are reported together with example case IDs.